An administrator in Claude for Government has three ways to handle plugin marketplaces for Claude Code. Leaving the default, **None**, gives members no marketplace to install from. Picking **Approved sources only** limits installs to what the **Approved plugin sources** list names. Picking **Any source** opens marketplaces apart from those on the **Blocked plugin sources** list, though two switches under Integrations can narrow it. The choice is made in **Plugin sources** on the **Config** page, available to agencies with Claude Code early access.